**How argument style decides what breaks in PHP model lookups**

Named and positional callers meet different effects of one removal in the Claude PHP SDK for API version `2026-10-21`. Positional callers must supply `workspaceID` and `requestOptions` one slot earlier than before. Callers who name the removed argument get `Error: Unknown named parameter $betas`. The dropped parameter is `betas` on `$client->models->retrieve()` and `$client->models->list()`, and beta headers now travel via `$client->beta->models`.

```php
// Before
$page = $client->models->list(betas: [$beta]);

// After
$page = $client->beta->models->list(betas: [$beta]);
```